Two weeks before a vineyard-management software firm switches Claude Enterprise to its own encryption key, a developer prints Anthropic's table of features that get switched off, finds none of her team's experimental tools on it, and marks the change as safe.

Absence from that table is not a guarantee. For customer-managed encryption keys (CMEK), which put an organization's data under its own key, the list of turned-off or changed features on Claude Enterprise is not exhaustive. Beta and research preview features might not be covered by CMEK, and they can break in CMEK organizations.

Her better move is to review the list with the team before setting up CMEK. During that review, the team can note which daily workflows depend on a beta or research preview feature and treat each one as possibly uncovered or likely to need a fallback.